**I'm an HR business partner, and our lawyer said she'd send me the HR version from the employment-legal `investigation-summary` skill. Am I right that it won't tell me how she weighed witness credibility or what she thinks our legal risk is?**

That's right. The `investigation-summary` skill, part of the Employment Counsel plugin (`employment-legal`) in Anthropic's claude-for-legal repository, drafts audience-specific summaries from a privileged investigation memo. Its instructions name three things that an HR summary must not include: attorney mental impressions, credibility methodology, and legal exposure analysis. Your first example falls under credibility methodology, and your second falls under legal exposure analysis. The skill also describes HR summaries as containing no privilege analysis.